`/anthropic/v1/messages` is the path of the Claude in Amazon Bedrock (`bedrock-mantle`) endpoint, which brought the Messages API to Amazon Bedrock in research preview on April 7, 2026. It used the same request shape as the first-party Claude API and ran on AWS-managed infrastructure with zero operator access. On that date the endpoint was available in `us-east-1`, and customers requested access by contacting their Anthropic account executive. Claude in Amazon Bedrock was opened to all Amazon Bedrock customers on April 16, 2026.